An organization that wants a smaller invoice at its next Claude Team plan renewal needs fewer seats on the plan, not just fewer people. Taking members off leaves their seats in place for reassignment, so the bill stays the same and no credit or invoice is created. On Team plans bought directly on the web, the step that lowers the charge belongs to an owner, who must cut the total seat allocation ahead of the renewal.